**I keep copying tickets from Linear into Claude Code by hand. Can it read them itself? Someone mentioned "MCP".**

Yes. MCP is what connects Claude Code to external tools such as GitHub, Linear, Slack, your database or your observability stack, so Claude can read issues and query data. An issue tracker is a common first connector.

To set up a server:

1. Add a `.mcp.json` file at the project root, or use `claude mcp add`.
2. Have each entry name a server package plus any environment variables it needs, usually an auth token.
3. Restart Claude Code.
4. Run `/mcp` to confirm that the server is connected.

Include the restart before you check the connection.